A backend engineer named Tomasz wants to see a Java program hand external tools to Claude. He opens the Java quickstart for building a Model Context Protocol (MCP) client, expecting code that constructs the client by hand, and finds mostly Maven dependencies and YAML settings.

That is by design. The Java MCP client quickstart is a demo based on Spring AI MCP auto-configuration and boot starters, so the starter creates the clients from configuration. It suits Tomasz if he wants a working chatbot with little wiring. If he would rather build synchronous or asynchronous MCP clients manually, the place to learn that is the Java SDK Client documentation at https://java.sdk.modelcontextprotocol.io/. The quickstart client uses MCP protocol version 2025-11-25 and does not connect to servers that accept only 2026-07-28.